The Python worker and the TypeScript web backend of a conference's talk-selection tool disagree about when the agent has finished ranking proposals. One looks only at why the session went quiet, and the other only at whether jobs remain. With dynamic workflows in Claude Managed Agents (beta), both checks belong in one test, evaluated on the same `session.status_idle` event: no workflow run is open, and the stop reason is `end_turn`.

Python:

```python
if not open_runs and event.stop_reason.type == "end_turn":
    break
```

TypeScript, inside a `for await` loop labelled `loop:`:

```typescript
if (openRuns.size === 0 && event.stop_reason.type === "end_turn") break loop;
```

Here `open_runs` and `openRuns` are sets of run IDs, added on `workflow_run.created` and removed on `workflow_run.status_ended`. Neither half suffices. A paused run is still open when the session idles, and a `requires_action`, `budget_reached` or `retries_exhausted` idle does not show that the agent read the run's ending notice.